For months, a media company's plugins synced from GitLab into its organization plugin marketplace on a Claude Enterprise plan. One morning the administrator sees an error that begins "Access denied," though nobody touched the repository.

In a GitLab-synced marketplace, errors that open with "Access denied" or "Authentication to … failed" concern the access token. It has expired, been revoked, or lacks a scope or role that the GitLab sync setup requires.

The remedy is a fresh credential. The administrator creates a new token that carries the required scopes and role. He then opens the organization's GitLab configuration, which is kept in Organization settings > Git providers, chooses Edit > Access token, and pastes the new token in.